**Q: I have the same MCP server in my local Claude Code config and as a claude.ai connector. My understanding is that the local one takes priority. Also, is there a limit on long tool descriptions?**

Your understanding is correct. Since Claude Code 2.1.84, MCP servers configured both locally and via claude.ai connectors are deduplicated, and the local config wins.

There is also a limit. The same release capped MCP tool descriptions and server instructions at 2KB. The cap exists to prevent OpenAPI-generated servers from bloating the context.